To avoid doing work twice, a newsroom research tool remembers the ID of every webhook it has handled and skips repeats. Even so, one publisher's welcome workflow ran twice after a single approval.

The filter can't catch this case. When a platform offers Enterprise Frontier Safeguards (EFS) to its customers on Claude Platform, one change can produce several `user_profile.program_status_updated` events, and they carry different top-level `id` values. To the filter each looks new, and nothing in the `id` shows that they stem from the same change.

The customer is a better key than the event. The handler reads `data.user_profile_id`, retrieves that user profile with `GET /v1/user_profiles/{id}`, and checks whether `programs.efs`, the field holding the EFS status, differs from what it saved last time. The welcome workflow starts only on a move to `active`, so extra events end in a lookup and nothing more.